**Q: I'm filling in an inventory of the external services our app depends on. For a remote MCP server that we reach through the Claude API, do I put Anthropic down as the provider?**

List the company that deployed the server. Several different companies have deployed remote MCP servers, which supply remote access to services and tools through the MCP protocol. The Anthropic MCP connector API is the means by which developers connect to them.

The same goes for a server you found among Anthropic's examples. Those are third-party services designed to work with the Claude API, and Anthropic neither owns, operates nor endorses them. For each entry in your inventory, review that server's security practices and terms before connecting, and keep connections to servers you trust.